Writing a small reusable function is the last task on a pottery studio's class-catalog generator: given Claude's reply, return the identifier of the PDF it made.

The catalog comes from the PDF Agent Skill (`pdf`), a pre-built Skill that runs through the code execution tool in a Messages API request. In the Python SDK, the file ID sits beneath two type checks:

```python
def find_file_id(response):
    file_id = None
    for block in response.content:
        if block.type == "bash_code_execution_tool_result":
            if block.content.type == "bash_code_execution_result":
                for output in block.content.content:
                    file_id = output.file_id
    return file_id
```

The first check selects blocks from the tool's Bash sub-tool, which runs the Skill's code. The second confirms that the block's `content` is a `bash_code_execution_result` before looping over its outputs and reading `file_id`.

This parsing matches the result types that current code execution tool versions, such as `code_execution_20260521`, return. The ID then goes to the Files API.